**A Claude Console organization ID in the Claude Desktop sign-in restriction**

A startup's infrastructure lead manages API access through a Claude Console organization. He wants the desktop app tied to that organization, so he plans to copy its ID into the app's policy and push it to every laptop tonight.

He should stop before deploying. `forceLoginOrgUUID` in the Claude Desktop policy restricts which claude.ai organizations can sign in, and its value is meant to be a claude.ai organization ID. Deployed on its own with a Claude Console organization's ID, it would lock his people out of Claude Desktop.

If his goal is Console sign-in for the whole app, the route is a third-party (3P) deployment. On Claude Desktop v4.16336.0 or later, that means setting `inferenceProvider` to `anthropic` and `deploymentMode` to `3p` in the Claude Desktop policy, plus `disableDeploymentModeChooser` set to `true` while any device runs an earlier version.